Only 0-20% of tasks could be handed off entirely: that is the share developers reported being able to "fully delegate," even though they used AI in roughly 60% of their work. The delegation range reflects what developers said about their own tasks. Both numbers come from research by Anthropic's Societal Impacts team, as cited in the 2026 Agentic Coding Trends Report.